**Q: I'm writing a Claude Code mod by hand and don't want to guess at event names. How do I find out what my installed version supports?**

Use two things together. Claude Code writes type declarations beside your mod, so read those, and then run the validator:

```bash
claude plugin validate
```

Between them, the type declarations and `claude plugin validate` show the events and methods that your version of Claude Code offers, and what Claude Code reads from your mod's code. A mod is a plugin whose hooks module, a JavaScript or TypeScript file, registers handlers for events. Creating one requires Claude Code v2.1.287 or later.